Replacing an Admin API key, the key that manages and reports on a Claude organization, begins with creating a new key. You use the normal creation steps for your kind of organization. A Claude Console organization follows the steps for a Console Admin API key. A Claude Enterprise organization follows the steps for an Enterprise Admin API key, which start with choosing scopes and continue on the API settings page in claude.ai.